Claude itself can supply the test cases for a prompt. A developer who has written a prompt for sorting support tickets, for instance, can have test cases for it generated automatically. Anthropic added this ability on July 9, 2024, and the place to find it was the Developer Console, where it generated test cases for prompts using Claude.